**Publishing up to 23 MiB from Claude Code**

A 20 MiB page or file, too large under the earlier caps of 16 MiB (pages and text files) and 15 MiB (everything else), fit within the limit after December 15, 2026. Claude Code 2.1.348 set the maximum at 23 MiB for both pages and files. The feature that received this higher publishing limit was the Artifact tool.